**Q: I expected the org's list of permitted IP addresses to have `list`, `add` and `remove` methods in the Rust SDK, the way workspace members do. Where are they?**

The IP allowlist resource doesn't have those methods. In the Anthropic Rust SDK, the beta resource `client.beta().organization().ip_allowlist()` offers just `retrieve` and `update`.

Call `retrieve(IpAllowlistRetrieveParams)` to read your organization's IP allowlist. It sends `GET /v1/organizations/ip_allowlist`. Call `update(IpAllowlistUpdateParams)` to change the allowlist, which sends `POST /v1/organizations/ip_allowlist`. When awaited, both methods return a `BetaIpAllowlist` rather than a `Page` of items. The path is the same for reading and writing and carries no ID, so the HTTP verb is the only difference between the two endpoints.